**What shows up at the history step of Claude for Manufacturing's inspection-to-capa chain if our quality document library is offline?**

An explicit statement. If the quality document library is not available, the `inspection-to-capa` skill in Anthropic's Claude for Manufacturing plugin tells Claude to report "no searchable history available" at step 3, the search for earlier occurrences of the same problem. The skill forbids staying silent there, because a reader takes silence to mean "no recurrence" when in fact nothing was searched. The distinction matters because the skill calls whether the earlier fix held the highest-value single line in the chain. A recurrence after a closed corrective action (CAPA) is a materially different finding from a first occurrence, and it changes what happens next.